Before adding a tool that accepts spreadsheets from Claude users, Hana audits her analytics company's MCP server. It has run for a while on an older protocol revision, and she wonders whether she must drop that revision or switch libraries.

File transfers for Claude connectors, the experimental feature that lets a tool receive files (uploads) or return them (downloads), set these server conditions:

* Serve MCP revision 2026-07-28 over Streamable HTTP. It goes alongside the revisions the server serves today, so Hana keeps the older one.
* Use a library version that supports revision 2026-07-28.
* To receive uploads, the library must also let a tool return an `input_required` result with the developer's own `_meta`.

Because her spreadsheet tool receives uploads, support for the revision alone isn't enough. She has to confirm the `input_required` and `_meta` ability too.